`client.organization.plugins.versions.with_streaming_response.download` is the Python SDK call that fetches a plugin version's `.zip` archive from the Claude Enterprise Plugins API as a stream. It takes the version ID as its first argument and `plugin_id` as a keyword, and it is used in a `with` block. The response's `stream_to_file` method writes the archive to disk. The call needs an Enterprise Admin API key with `read:plugins`.

```python
client = anthropic.Anthropic()

plugin_id = "plugin_01Hq3vX8kZcN2mB7pR4tY9wL"
version_id = "pluginver_01Km7tL4pR9xF5sU2zV3jP6q"

with client.organization.plugins.versions.with_streaming_response.download(
    version_id,
    plugin_id=plugin_id,
) as response:
    response.stream_to_file(f"{plugin_id}_{version_id}.zip")
```